# Worked Example: Probing Dependencies Before a Managed Agents Kickoff

A developer has a conversational agent in Claude Managed Agents that summarizes open tickets through an MCP server. The agent and environment were created earlier, and their IDs were placed in environment variables. The Python runtime code now has to start a session, meaning one run of the agent.

**Step 1.** Load `AGENT_ID` and `ENV_ID`. The runtime never calls `agents.create()`. Putting it unguarded beside `sessions.create()` would produce a fresh agent per run, the top Managed Agents anti-pattern. A single-file version would wrap creation in `if not os.getenv("AGENT_ID"):`.

**Step 2.** Call `sessions.create(agent=AGENT_ID, environment_id=ENV_ID, async_tools={"type": "enabled"}, resources=[...], vault_ids=[...])`. If the environment's `limited` networking blocks one of the agent's MCP server hosts, this call fails with a 400. Success proves less than it seems: a wrong credential stays hidden until first use, and so does a blocked host that the agent contacts only from the sandbox while running.

**Step 3.** Print the live view at `https://platform.claude.com/workspaces/default/agents/sessions/{session.id}`, replacing `default` with the workspace slug.

**Step 4.** Spend one cheap turn on a probe:

> Confirm you can reach the ticket service and list 1-2 items; don't start the task.

Suppose the credential was mistyped. The failure shows up here, before the real work has begun.

**Step 5.** Once the probe is verified, send the real kickoff with the event stream already open. Loop until `session.status_terminated`, or until `session.status_idle` with a `stop_reason` other than `requires_action`.

An agent with no MCP servers, credentials or locked-down hosts can omit step 4.